Team and Enterprise customers gained a new way to work with Claude as a group on June 23, 2026, when Anthropic announced a beta that began in Slack. Those two account types were the ones named as eligible, and the feature let their users tag @Claude in Slack channels to hand over work. The product released in beta that day is called Claude Tag.